Using a Go module from a host you trust, such as `go.example.com`, that is outside the well-known public module hosts takes two steps in Claude Managed Agents (beta) under `limited` networking. The environment lists the host in `allowed_hosts`, plus a second host if the code is stored elsewhere. In Python:

```python
"networking": {"type": "limited", "allowed_hosts": ["go.example.com"]}
```

The other step repeats every session and precedes the fetch: the agent runs `go env -w GOPRIVATE=go.example.com`, with a comma-separated list as the `GOPRIVATE` value when there are multiple hosts.